Identity, timestamps, labels and linked IDs all appear on the example Workspace returned by the Claude API's beta List Workspaces endpoint (`GET /v1/organizations/workspaces`). The Workspace's `wrkspc_...` identifier is in `id`, alongside `name` and `display_color`. Timestamps are in `created_at` and `archived_at`. Key-value pairs such as `"env": "prod"` are in `tags`. An `ekey_...` ID is in `external_key_id`, and a `uprof_...` ID is in `user_profile_id`. The remaining fields are `compartment_id`, `data_residency` and `inference_data_privacy`. The object's `type` is `"workspace"`, and its schema name is `BetaWorkspace`.